The CKEditor plugin for Claude helps a developer select an editor type as part of setting up CKEditor 5, the rich-text editor, in a JavaScript project. Five types are on offer for that choice: Classic, Decoupled, Inline, Balloon and multi-root. Selecting one is a single step in a longer setup workflow that the plugin covers, alongside tasks such as choosing an install method and loading CSS.